Claude Platform on AWS matches the Claude API in how it offers self-hosted sandboxes, the Claude Managed Agents option that executes an agent's tool calls on infrastructure you control. Each of the two platforms exposes the feature through the Managed Agents API, each marks it as beta, and each supports it for all models. The model is configured on the agent, not on the environment.